On Monday a database administrator gave the team's AI agent a key so it could run maintenance. On Tuesday she wonders whether someone with far fewer rights could ask the same agent to do something using that key. Anthropic's guide "Zero Trust for AI Agents" covers this as memory-based privilege retention. It happens when agents cache credentials or keys for context reuse without proper memory segmentation, which is the separation of what an agent remembers. Without that segmentation, an attacker can prompt the agent to perform actions that the attacker's own credentials would never allow. The agent pulls cached secrets from a prior secure session and executes the request. The guide describes the effect as escalating privileges across session boundaries.